After pointing Claude's Office add-ins at the company's monitoring endpoint through the Claude admin console, Dmitri notices that some early activity never reached his system. He also wants to know whether Anthropic gets a second copy of every span.

In Claude for M365, once the add-in has loaded a custom OpenTelemetry collector's settings, it sends spans only to that collector. Spans that go to Anthropic's own collector are always allowlist-filtered, which strips sensitive attributes.

The gaps have an explanation. For a collector set in the Claude admin console, traces and diagnostic logs take Anthropic's filtered path in two periods: before the collector's settings have loaded, and after a read of those settings fails, until a later read succeeds. Telemetry from those periods goes to Anthropic in filtered form instead of to Dmitri's collector.